**Q: Could someone show a complete, minimal custom tool for the TypeScript Agent SDK, imports included?**

Import `tool` from `@anthropic-ai/claude-agent-sdk` and `z` from `zod`, then pass a name, a description, a Zod input shape, an async handler and optional extras:

```typescript
import { tool } from "@anthropic-ai/claude-agent-sdk";
import { z } from "zod";

const searchTool = tool(
  "search",
  "Search the web",
  { query: z.string() },
  async ({ query }) => {
    return { content: [{ type: "text", text: `Results for: ${query}` }] };
  },
  { annotations: { readOnlyHint: true, openWorldHint: true } }
);
```

The tool is named `search` and accepts one string parameter, `query`. Its handler returns a `content` array holding a single text item. The annotations hint that the tool doesn't modify its environment (`readOnlyHint`) and that it interacts with external entities (`openWorldHint`).